What a developer holds in hand, a dict or a class, selects the argument for schema-constrained Claude output on version 1.x of the `anthropic` Python SDK. A JSON schema written as a dict belongs under the `"format"` key of `output_config`. A Pydantic model or other class can go straight to `parse()`, `stream()`, `tool_runner()` or the non-beta `messages.count_tokens()` as `output_format`, where a type is the only value still allowed.

```python
with client.messages.stream(..., output_format=Recipe) as stream:  # class
    message = stream.get_final_message()

with client.messages.stream(..., output_config={"format": {"type": "json_schema", "schema": recipe_schema}}) as stream:  # dict
    message = stream.get_final_message()
```